**Should I warn colleagues about a pause before redeploying our Claude Enterprise MCP tunnel? It's on Docker Compose.**

With the normal redeploy, expect a gap on that host. It takes no new requests until two things have happened: its open calls have ended (a stopping tunnel client allows them up to 60 seconds), and the new tunnel client has connected.

A separate no-gap procedure keeps a single host serving by starting a second Compose project from the same directory before stopping the first. It requires all four of these conditions:

- The tunnel is below its tunnel client limit.
- `docker-compose.yaml` has only the services `setup`, `mcp-proxy` and `tunnel-client`.
- The file has no `name`, `networks`, `ports`, `container_name` or named volume.
- Your MCP servers don't use the first project's Docker network.

If any condition fails, deploy with the gap.